**Q: We were granted Claude access on Amazon Bedrock in the one region we use. That covers a `us.` model ID in Claude Code GitHub Actions, right?**

One region isn't enough for that kind of ID. Running Claude Code GitHub Actions through Amazon Bedrock requires access granted to Claude models, and a model ID that begins with `us.` is a cross-region inference profile. Cross-region inference profiles need that access granted in every region of their region group, not only in the region where you normally work. Before you point a workflow with `use_bedrock: "true"` at a `us.` model ID, confirm that Claude model access has been granted across the whole group.